**Annotated output: reading `prefix_diff.py` line by line**

On Claude models with preserved thinking, such as Claude Fable 5.2, the Claude API checks that everything before a `thinking` block matches what produced it. When a request fails that check for several reasons, the response reveals only part of the picture. The API reports the earliest edit alone: the diagnosis header carries the first failing block's cause, and the kind reads `multiple`. The remaining edits come from running `prefix_diff.py` on each conversation's first-break pair, the two requests between which history first changed.

```
system[0] changed at char 78
messages[0] (user) content[0] (text) changed
messages[2] (user) content[1] (text) removed
```

These are attribution lines, and each describes one edit with one site in the harness code.

- The first says the system prompt differs, starting at character 78. A date rendered on every request could produce it.
- The second says the opening user message was altered.
- The third says a content block was taken out of an earlier user message, as happens when a reminder is injected and later stripped.

Stacked causes like these are the usual case in a harness that grew over time, so work proceeds by line and not by pattern. Rank the lines, then give each its own diff.

For every line, decide whether the edit was intended. Accidental edits are removed. Deliberate ones are recast in append-only form, the shapes Anthropic's own agent products use, under one principle: the transcript is the source of truth, and later information goes at the tail, never into the head. For the first line, that means storing the system prompt's bytes once and sending changes as appended messages. A plain mid-conversation `role: "system"` message needs no beta on Claude Fable 5.2.